**Could someone sketch a complete handler for one Claude batch result item? TypeScript, every outcome covered.**

Branch on `result.result.type`, which has four cases in the Claude Message Batches API. A `"succeeded"` item holds the reply in `result.result.message`; print `block.text` for `content` blocks of type `"text"`. An `"errored"` item holds an error, `"canceled"` marks a canceled request, and `"expired"` calls for resubmitting the request. With `client` from `new Anthropic()` and `messageBatch` from `client.messages.batches.create()`:

```typescript
for await (const result of await client.messages.batches.results(
  messageBatch.id,
)) {
  switch (result.result.type) {
    case "succeeded":
      for (const block of result.result.message.content) {
        if (block.type === "text") console.log(block.text);
      }
      break;
    case "errored":
      console.log(result.result.error.error.type);
      break;
    case "canceled":
      console.log(`[${result.custom_id}] Canceled`);
      break;
    case "expired":
      console.log(`[${result.custom_id}] Expired - resubmit`);
      break;
  }
}
```